**Q: I built a reviewer agent that I trust. How do I make it available to Claude Managed Agents workflow runs? I use the Java SDK.**

List it as a predefined agent. A workflow run in Claude Managed Agents (beta) can use two kinds of agents. An inline agent is one that the workflow program defines itself. A predefined agent is one that you list in the `workflows` setting of the agent's `multiagent` block. In Java that list is called `predefinedAgents`, and PHP uses the same name. C# and Go call it `PredefinedAgents`, inside `Workflows`. Elsewhere it's `predefined_agents`. Your reviewer goes in that list, while any agent the program defines for itself is inline.